**How an abort listener can retain a request body**

A long-lived abort signal can stop a request body and its options from being collected if the listener attached to it is an inline arrow function, since such a function captures the entire enclosing scope. The CLAUDE.md of anthropic-sdk-typescript warns about this leak: the listener and its captured values survive for the lifetime of the caller's signal. Its remedy is to construct the listener in a small function of its own that receives only the necessary values, the approach taken by `_makeAbort` in `src/client.ts`.